**Questions and answers on QuickDesign avatar requests**

The QuickDesign skill in the quickdesign plugin (GitHub repository anthropics/claude-plugins-community) separates edit-style prompts, which modify an uploaded avatar photo, from compose-style prompts, which request a new frame. These cases show how the skill assigns them for UGC (user-generated content) video.

**A creator uploads a real selfie and wants to hold a product in the same room, looking like an ordinary social post. Which style fits?**
Edit-style, which is the default. The photo is a real creator selfie, the setting is unchanged, one local change is needed, and the user does not want an AI-generated look. A pose change or a state change also counts as a single local change.

**What does a correct prompt for that case look like?**
The skill gives this example, where `@Image1` is the avatar and `@Image2` is the product:

```
Edit @Image1 to add a beige low-top sneaker matching @Image2 EXACTLY,
held with both hands at chest level. Keep the room, lighting, outfit,
hair, makeup, jewelry, and pose framing unchanged from @Image1.
```

**Why is the room not described?**
The skill says to trust the reference and describe only what is new. Long prompts that prescribe the scene set off compose mode by accident.

**The selfie shows a bedroom, but the segment needs a kitchen. What then?**
A required change of setting is one of the cases reserved for compose-style.

**Are there other such cases?**
There are three more. Compose-style applies when outfit, pose, setting and lighting change simultaneously, when the photo is too distant from the target to edit (a portrait that must become full-body), and when the user explicitly requests a "polished" or "studio" look.